A new hire at a language-school franchise reports that the teardown for a homework-feedback tool "is broken": `terraform destroy` exits with a failure and the Amazon S3 bucket is still there. The failure is by design. In the Terraform setup for customer-owned storage with Enterprise Frontier Safeguards (EFS, in beta on Claude Platform), four things carry `prevent_destroy`: the key, the bucket, the bucket's settings and its bucket policy. Because of that, `terraform destroy` without `-target` fails and destroys nothing, so the roles are still present too.

If the goal is to end Anthropic's access as the last step of leaving the bucket, use the removal command in the Terraform file's header, from that file's folder, with the region and values from setup. It removes only the roles and their policies. Confirm that the plan lists only `aws_iam_role` and `aws_iam_role_policy` resources before typing `yes`.